A real estate site runs a nightly shell job that has Claude write property descriptions. The developer wants to log how much each call consumes, and so far he estimates it by counting the words of the prompt and the reply.

The Claude Messages API already reports the token counts in each response. The `usage` object has `input_tokens` for what was sent and `output_tokens` for what was generated, and the JSON tool `jq` reads both:

```bash
response=$(curl -s https://api.anthropic.com/v1/messages \
  -H "Content-Type: application/json" \
  -H "x-api-key: $ANTHROPIC_API_KEY" \
  -H "anthropic-version: 2026-10-21" \
  -d '{"model":"claude-opus-5-6","max_tokens":16000,"messages":[{"role":"user","content":"Describe a two-bedroom flat with a balcony."}]}')

input_tokens=$(echo "$response" | jq -r '.usage.input_tokens')
output_tokens=$(echo "$response" | jq -r '.usage.output_tokens')
```

He drops the word count and writes the values of `usage.input_tokens` and `usage.output_tokens` to the log for each listing.